**Q: Sprint planning question. If a capability is listed as a Claude Platform feature, can I take it as usable from anywhere on the platform?**

Check before you commit. Claude Platform features are built to work across the platform's APIs, but availability is stated feature by feature: the page for each feature tells you where you can use it. Read that page for every feature in your design, whether it's prompt caching, the Files API or the MCP connector.

Two other properties are also given per feature: eligibility under zero data retention (ZDR) and HIPAA readiness. Anthropic lists them in its API and data retention reference, so look up each feature there rather than carrying over the answer from another one.